**Which workers can mount memory stores?**

*Hi! I'm new to self-hosting Claude Managed Agents and have an `ant` CLI that I installed a while back. Will any worker handle memory stores, or do I need something particular?*

You need a worker that is able to mount memory stores, and there are two routes. One is the `ant` CLI at version 1.33.0 or newer, so upgrade if your install predates 1.33.0. The other is `EnvironmentWorker`, which you can take from the Python SDK, the TypeScript SDK or the Go SDK. The worker matters because in a self-hosted environment of the Managed Agents beta, it is the process that downloads each store into the sandbox and syncs the agent's changes back.